An administrator who wants to know who viewed the cost report can query the Claude Compliance API activity feed. The matching entries identify the viewer through `actor` and otherwise contain just `id`, `created_at`, `organization_id` and `organization_uuid`, with nothing further about the report itself. The type to filter on is `platform_cost_report_viewed`:

```
GET /v1/compliance/activities?activity_types[]=platform_cost_report_viewed
```